`sc-pos-developer` and `sc-salesforce-manager` are two agents in the StoreConnect Agent Skills plugin from the Claude marketplace. The first configures and extends StoreConnect point of sale (POS), including outlets, registers, payments, fulfillment, layouts, views, actions, printing, sync and hardware. The second manages StoreConnect records and relationships through connected StoreConnect tools or Salesforce data tooling, and is meant for data operations on store content, catalog, theme and configuration.